`ANTHROPIC_FOUNDRY_AUTH_TOKEN`, the variable that holds a Microsoft Entra ID bearer token for Claude Code on Microsoft Foundry, takes precedence over the other two authentication methods. It wins over `ANTHROPIC_FOUNDRY_API_KEY`, which holds an API key copied from the Microsoft Foundry portal, and it also wins over the Azure SDK default credential chain that Claude Code otherwise uses for Microsoft Entra ID sign-in.